**I updated my agent's policy, but the running session ignores it**

*Changed my agent toolset from `always_allow` to `always_ask` by updating the agent. The session that was already running still executes calls without asking. Is there a propagation delay?*

There's no delay to wait out. In Claude Managed Agents (beta), a running session keeps the toolset configuration it was created with, and that includes its permission policies, the settings that decide whether tool calls can run. An agent update applies only to sessions created after it. New sessions will hold each call for your approval under `always_ask`, while the older session continues under `always_allow`, running calls without a check. To change the policies of a session that already exists, update that session's tools directly.